**Getting back to the newest message on a MacBook**

MacBook users of Claude Code's fullscreen rendering (research preview) have no default key combination that returns them to the end of the conversation. The reason is that macOS doesn't deliver `Ctrl+Fn+→`, the substitute for `Ctrl+End`, to Claude Code. With a mouse you can wheel down until you hit the bottom, at which point the view follows new output again, or you can click the floating `Jump to bottom` button. For a keyboard solution, assign a chord your keyboard is able to send to the action named `scroll:bottom`.